The `statuses[]` query parameter narrows a Claude Managed Agents (beta) thread list to threads that have certain statuses. Repeat the parameter to give more than one status. A list request without it returns the session's threads of every status. This query string selects the threads that are either running or idle:

```
?statuses[]=running&statuses[]=idle
```